Some requests to Leila's market-research service need one assistant agent and others need six. She currently starts six every time and tells the spare ones to stay quiet.

The async subagents (dynamic spawn) pattern fits this better. It comes from the Claude Cookbook recipe "Async multi-agent orchestration" and runs on the Anthropic Python SDK with asyncio. Instead of beginning with a fixed team, a lead agent creates helpers at run time through three custom tools that the application defines and handles: `create_subagents` spawns helpers, `get_status` reports their state, and `kill_subagents` cancels them. The lead's tool-use loop receives them like this:

```python
tools=[*SUBAGENT_TOOLS, *BASE_TOOLS],
extra_dispatch={
    "create_subagents": _create,
    "get_status": _status,
    "kill_subagents": _kill,
},
```

`SUBAGENT_TOOLS` lists the three definitions, `extra_dispatch` maps each name to its Python handler, and `BASE_TOOLS` holds the messaging tools `send_message` and `wait_for_message`. The path is spawn, check status, collect reports via `wait_for_message`, then kill.